**Getting usage and dependency reports for a 3B tenant**

Usage and dependency reports for a 3B tenant can be pulled by Claude during a conversation. The reporting tools include `get_billable_usage_report` and `get_dependencies_report`, along with `get_ai_report` and `get_connectors_report`. Claude reaches them with the permissions of the user who signed in over OAuth. They are part of the Tines 3B connector, which is listed in the Claude marketplace.